# Worked Example: Following `canopy` From the Makefile to the Agent Session

In anthropics/riv2025-long-horizon-coding-agent-demo, an archived demo that builds applications from GitHub issues on AWS Bedrock AgentCore, the variable `PROJECT_NAME` decides which project the agent builds. This example traces its default value, `canopy`.

**Step 1: the Makefile sets it.** The value travels as an environment variable through AgentCore into the container. Environment variables come with a warning in the project's CLAUDE.md: the `update-runtime-env` target replaces every one of them, so a new variable added only to `launch` disappears at the next update. Issues #5 to #13 traced back to `CLAUDE_CODE_USE_BEDROCK` going missing that way.

**Step 2: the orchestrator reads it.** `bedrock_entrypoint.py` clones the repository and looks up the name:

```python
os.environ.get("PROJECT_NAME", "canopy")
```

It resolves the build plan path, sets up the environment and spawns `claude_code.py` as a subprocess, passing `--project {project_name}`. It handles both GitHub mode (from issues) and legacy mode.

**Step 3: the session manager loads prompts.** `claude_code.py`, which wraps the Claude Agent SDK, reads from `prompts/canopy/`. Only `BUILD_PLAN.md`, the full project specification, is required. `EXAMPLE_TEST.txt`, `DEBUGGING_GUIDE.md` and `system_prompt.txt` are optional. Three shared files in `prompts/` load regardless of project: the base `system_prompt.txt`, a general `DEBUGGING_GUIDE.md` and `FRONTEND_AESTHETICS_GUIDE.md`, which gives UI design guidance.

**Step 4: the session runs.** `claude_code.py` manages the conversation loop, screenshots and git operations. The Dockerfile creates a non-root user named `agent` (UID 1000), because the `bypassPermissions` setting needs one: the Claude CLI refuses `--dangerously-skip-permissions` when it is running as root.